**Q: I'm following the steps to move our Python code to the Claude Agent SDK, and the very first command gave me a warning. I ran `pip uninstall -y claude-code-sdk` and got `WARNING: Skipping claude-code-sdk as it is not installed.` Did I break something?**

Nothing is broken. That is what pip prints when the old Claude Code SDK package, `claude-code-sdk`, isn't installed, so there was nothing for it to remove. The message is expected in that case, and you can go straight on to the next step of the migration, which is installing the new package:

```bash
pip install claude-agent-sdk
```